A moving company's developer is writing a handover note for the colleague who administers Okta. Their quote-drafting service should reach the Claude API with its Okta identity, and the note needs an ordered checklist.

The feature is Workload Identity Federation, which exchanges an Okta JWT for a short-lived Anthropic access token. One common path through Okta has six steps:

1. Create an app integration of type **API Services**.
2. Configure client authentication.
3. Set the audience to `https://api.anthropic.com`.
4. Grant a scope, for example `anthropic.access`.
5. Create an access policy that lets the app request that scope.
6. Optionally, add custom claims.

The note should carry two caveats. Exact navigation depends on the Okta org configuration and the admin console version. This path is also only one way to configure Okta, so the setup should follow the company's guidance and security practices.